**Worked example: reviewing a Pinterest account with MakeBox for Pinterest**

Suppose a user with a recipe account on Pinterest wants to see how the account is doing and then reorganize it. The MakeBox for Pinterest plugin for Claude suits this job because it does more than create Pins (Pinterest posts). Boards and sections, analytics and trends, a content calendar and an in-chat visual workspace are all within its scope.

**Reading the numbers.** The user asks which Pins have done best. This falls to `pinterest-insights`, which reads Pinterest analytics, top Pins and trends through MakeBox for Pinterest and explains them plainly. A prediction of next month's results is outside what this component offers, since it works without forecasts or promised results.

**Reorganizing.** Next, the user wants to rename a board, move a few Pins and fix the wording on one of them. The `manage-boards` component handles the user's boards, sections and existing Pins, and it can list, create, rename, edit Pin text, move or delete. The rename, the moves and the text edit are all changes, so they require the user's approval, as a deletion would.

**Checking visually.** Finally, the user wants to look over the account in a panel. If the client supports MCP Apps, `pinterest-workspace` opens the MakeBox for Pinterest panel beside the chat for reviewing boards, the queue, the journal and analytics. New Pins can also be created there with file upload. Without MCP Apps support in the client, this panel is not available.